Between lessons, a secondary school history teacher uses Claude for two kinds of help. Sometimes he has a one-line question. Other times he needs a set of slides for a staff meeting. He wants to know whether he must decide in advance which kind of session he is starting.

He does not need to, once the unification of Claude Cowork and chat reaches his account. Anthropic announced that the two are now one Claude, and that a user can "ask a quick question or hand Claude a bigger task, like a report, a spreadsheet, or a presentation, without choosing a mode first." The teacher types either request into any conversation, because everything Cowork does is available there. Anthropic said the rollout starts with Pro, Max, and Ultra plans, and that Team and Free plans follow.